A home-brewing Q&A site enabled automatic retries for refused questions with the beta header `server-side-fallback-2026-06-01`. Its developer now replaces the hand-written list of backup models with a shorter setting:

```json
"fallbacks": "default"
```

Every call to the Claude API returns a 400 `invalid_request_error`:

```text
fallbacks: Input should be a valid array
```

This is server-side fallback, a beta that retries a refused request on another model. The value `"default"` is rejected when it is sent with `server-side-fallback-2026-06-01`. The developer either switches the header to `server-side-fallback-2026-07-01` or goes back to a list.

The same message has a second cause. The `fallbacks` value must be `"default"` or a list of entries, so any other string, such as a misspelling or a bare model name, also returns this error.